One subagent calls a custom tool while a second subagent in the same Claude Managed Agents (beta) session continues working. The session can't go `idle` yet, since that status requires that no thread is `running`. A client that waits for `session.status_idle` may therefore hear about the call very late. The earlier trigger is the `agent.custom_tool_use` event cross-posted to the session-level stream, and the client can act on each call's outcome when that event arrives.